Whether Anthropic has confirmed who is behind a plugin is shown in the Claude marketplace by a field called "Developer tier". When that field reads Verified, the plugin comes from a developer whose identity Anthropic has verified. One plugin with this tier is Stack Internal, which is listed under Reference docs and made by Stack Exchange, Inc.